**Q: What happens if I ask the claude-for-legal law-student flashcards skill for cards without giving it an outline? How do I know which ones to trust?**

The skill has a rule it calls confidence discipline. When you provide an outline, notes or a casebook excerpt, each card's question and answer come from that material. When Claude works from its own knowledge with no such material, the skill has it flag every card stating a rule it isn't fully confident of:

```
[VERIFY: rule — confirm against source]
```

Check a flagged card before committing to it as a learning target. In areas Claude doesn't know well, the skill tells it to generate fewer cards rather than invent. The stated reasoning: "Better to have 8 good cards than 20 where 5 are wrong."